Streaming in self-hosted Claude Managed Agents depends on the model gateway accepting streamed calls. A gateway that refuses them makes every turn fail for as long as streaming is on. The preferred fix is to make the gateway accept streamed calls. If that can't be done, turn off streaming, which requires the `gateway` provider and ends with setting `inference.gateway.streaming` to `false`.